How do you enable reuse rules for earlier reasoning on Claude Fable 5.2? You don't, because they're already active. Whether requests go through Managed Agents or the Messages API, a supported model always applies the feature that decides which returned thinking blocks it may use. That feature is preserved thinking. It isn't universal: it exists on select Claude models, and some cloud platforms list fewer of them than the Claude API does.